**I'm new to Zoom's APIs and was bracing for a long list of QSS endpoints, with creates and deletes and so on. Is that what I should expect?**

No, the list is short and contains only GET requests. The QSS reference in the Zoom plugin for Claude (GitHub repository anthropics/knowledge-work-plugins) counts 3 endpoint operations on 3 path templates for the Zoom QSS API, and each one lists a QoS Summary. The operations are grouped under 2 tags, the category labels that the inventory sorts endpoints by. Dashboards holds 2 operations, one for meeting participants and one for webinar participants. Video SDK Sessions holds 1 operation, for session users.